A data scientist at a logistics company has been asked to choose a language model for checking Japanese paperwork. Public scoreboards leave her unsure how any model would handle her company's actual documents, and she wonders how others have made the choice.

Nomura Research Institute (NRI), a Japanese consulting and IT solutions firm, has a method she can study. As Anthropic's case study describes it, NRI evaluates multiple AI models to find the best fit for each specific task. Instead of standard industry benchmarks, it develops custom tests based on real Japanese business operations, so that it can assess performance in practical settings. Through this process NRI selected Claude in Amazon Bedrock for its specialized terminology review system for Japanese business documentation. Claude 3.5 Sonnet achieved top performance in NRI's internal benchmarks, according to the case study.